Two triggers call for replacing credentials in an MCP tunnel deployment on Claude Platform (research preview): a recurring schedule, and any suspicion of compromise, which means acting right away. In either case the items to rotate are the tunnel token and the server certificate. Protection at rest is a separate duty, met by handling tunnel tokens and private keys the way the organization manages its secrets.